Two things landed on customer success manager Anneke's desk this week. One account suddenly has people visiting the pricing pages, and at another the person who signed the deal is gone. She asks what to do about each. The watchlist skill in the partner-built Common Room plugin (anthropics/knowledge-work-plugins) assigns a next step to both cases and hands the follow-up to other skills in the plugin. For an intent or engagement spike, the next step is to research the account with account-research or to draft outreach to the person engaging with compose-outreach. When a buyer or champion left, the next step is a note on the account plus a buying committee check, done with account-research. Anneke sees these in the report's Next step column, and the note is written only after she approves it.